**Redeploying self-hosted workers without losing memory edits**

Replacing a running worker during a deploy can cost unsynced memory store edits in self-hosted Claude Managed Agents, since a killed worker performs no teardown. Avoiding that takes two things. In the application code, SIGTERM and SIGINT must trigger cancellation, as the SDK worker registers no handlers of its own. In the shutdown procedure, SIGTERM goes first and a hard kill comes no sooner than 30 s later. The worker in question is `EnvironmentWorker` (Python, TypeScript or Go).